Security Center is generally available on Claude Enterprise, with one stated exception to its default state: it is off by default for HIPAA-ready organizations. The feature is the page where Owners and members they choose review security settings for chat, Cowork, and Claude Code. An Enterprise organization that is HIPAA-ready therefore starts with it turned off.